A tool result marked `status: "running"`, or a use of the wait tool, in a Claude API `/v1/messages` request creates no extra storage as long as no message thread is involved. Once the conversation uses `thread`, the thread's retention governs all of it, running calls too, and threads are outside zero data retention (ZDR). The feature in question is async tools, which qualifies for Legacy ZDR and EFS ZDR (Enterprise Frontier Safeguards, in beta) and does not qualify for HIPAA readiness.